**Which return address to allow after login**

Lena looks after the authorization server at an events agency, and it only sends users back to addresses on an approved list. A colleague is adding the agency's booking MCP server as a connector in Claude for Outlook, deployed through an LLM gateway, and asks her what to approve.

The Claude for M365 add-ins on third-party platforms (Amazon Bedrock, Google Cloud Vertex AI, Microsoft Foundry, or an LLM gateway) sign users in to a connector with the OAuth 2.0 authorization-code grant with PKCE. The connector's authorization server must accept this redirect URI:

```
https://pivot.claude.ai/auth/gateway-callback
```

The requirement covers every server that offers a "Connect" button, whether it is listed in `mcp_servers` or in the Enterprise Admin Console. Lena adds that address to the approved list, so the browser can be sent there once a user has signed in.